A plain letter bound as a shortcut can stop being typeable in one part of Claude Code while staying typeable in another. Inside a dialog's or panel's text field, the unmodified character goes straight to the field. In the place where bindings are checked first, each keypress is compared with active keybinding contexts like `Chat`, and it becomes text only if nothing claims it. That place is Claude Code's main prompt.